Between requests, a Python job worker for a grant-writing assistant parks conversations in a queue as JSON, converting each block with `model_dump()` and resending it through `client.messages`. The first request after a conversation is summarized gets rejected.

The summary is a `compaction` block from on-demand compaction, a Claude API beta (header `compact-2026-09-04`). A plain `model_dump()` adds `citations: null` and `text: null` to that block, and the API rejects the result.

The Python SDK's intended route for this feature is `client.beta.messages`. Code that stays on `client.messages` and serializes blocks by hand must use `to_dict()` or `model_dump(exclude_none=True)`. With `summary` as the compaction response:

```python
blocks = [block.model_dump(exclude_none=True) for block in summary.content]
history = [{"role": "assistant", "content": blocks}]
```

Later requests that carry the block still need the beta header.